**Key terms for event-level streaming with tools in the Anthropic Ruby SDK**

The terms below describe what Ruby code sees when it reads a streamed Claude API response event by event. They apply to a new stream, meaning one that has not been read yet, created by `client.messages.stream` with the `tools:` argument.

**`stream.each`.** The iterator that gives event-level access. It yields two kinds of objects in one loop.

**Raw events and helper events.** These are the two kinds: the raw events of the stream, plus helper events supplied by the SDK. Because they share a loop, code selects the ones it wants by class, using `event.is_a?(...)`.

**Tool input.** The input that Claude supplies for a tool call. While the stream runs, it arrives only as fragments.

**`Anthropic::Streaming::InputJsonEvent`.** The event class to test for when reading tool input as it streams. Its `partial_json` holds one fragment.

**Accumulated message.** The message that `stream.accumulated_message` returns at the end of the stream. Tool input is held there in parsed form.

**`:tool_use` block.** A content block in the accumulated message whose `type` equals the symbol `:tool_use`. Its `input` is the parsed tool input.

The terms fit together in two passes that share one stream, fragments first and parsed input afterward:

```ruby
stream.each do |event|
  print(event.partial_json) if event.is_a?(Anthropic::Streaming::InputJsonEvent)
end

stream.accumulated_message.content.each do |block|
  puts block.input if block.type == :tool_use
end
```

The first loop is where progress can be shown. Code that needs the parsed input belongs in the second loop, where the `block.type == :tool_use` test picks the tool calls out of the message's content blocks.